**Q: As employment counsel, I want to know what research standard the wage-hour-qa skill sets before Claude states a rule.**

The skill, part of the employment-legal plugin in anthropics/claude-for-legal, has a rule titled "Research before answering." It tells Claude to identify the currently operative rule for the jurisdiction and question, and to cite the controlling primary source (a statute, regulation, wage order or case) with a pinpoint cite. Claude is to note the effective date and whether the rule was recently amended, indexed or is in litigation, then state the rule in one paragraph tied to the cite. If Claude is uncertain or cannot verify the current state of the law, it is to say so and flag the point for attorney verification rather than state an unconfirmed rule.